A developer at a market research firm wants stricter screening for output from the firm's survey database tool. His code walks backward through every conversation to learn which tool produced each result.

With Inference hooks for Claude Enterprise organizations, that lookup is generally unneeded. The transcript Anthropic sends to the AI security server, the endpoint that returns allow or deny verdicts, includes `tool_name` on each `tool_result` block so a policy can condition on tool identity without cross-referencing an earlier block. The name can be `null` when it isn't known.

The block's `content` is the output as text, with parts joined by newlines. Binary parts such as images become placeholder markers, and raw bytes are never sent. `is_error` says whether the call failed, and `tool_use_id` is the matching `tool_use` block's `id`. In Python, with the firm's own tool name:

```python
def is_survey_output(block):
    return block["type"] == "tool_result" and block["tool_name"] == "survey_db"
```